# How to keep a 5-minute prompt cache warm on Claude Opus 5.5

A keep-alive is a Messages API request sent during a pause so that a cached prompt prefix does not expire.

1. **Know the prices.** Claude Opus 5.5 lists, per million tokens, $5 USD for a 5-minute cache write, $8 USD for a 1-hour write, and $0.20 USD for a cache read, alongside $4 USD input and $20 USD output. A refresh pays the read price on the prefix, which is far below a rewrite.

2. **Confirm that long pauses are occasional.** In Anthropic's triage measurement on Claude Opus 5.5, keep-alives using `max_tokens: 1` cost 8% to 18% less than the 1-hour setting when 5% and 10% of turns were paused. When every turn followed a pause, they cost 4% to 6% more at 6 minutes, 9% to 10% more at 20 minutes, and 56% to 58% more at 45 minutes. Use the 1-hour duration in those cases.

3. **Match the figure to your effort level.** Effort trades cost for intelligence. Claude Opus 5.5 defaults to `medium`, where the saving was 8% to 13%; at `high` it was 10% to 18%. Claude Sonnet 5.5 differs, defaulting to `high`.

4. **Send the refresh before expiry.** A request with `max_tokens: 0` also refreshes the cache. Anthropic tested it three times each on Claude Fable 5.1, Claude Opus 5.5, Claude Sonnet 5.5, and Claude Haiku 5.5, with a 10,000-token system prompt. Sent 4 minutes after the write, it returned no output, read the full entry, and wrote nothing. A request at the 8-minute mark still read everything. With no refresh, that request found nothing and rewrote the prefix in all 12 trials.

The savings in steps 2 and 3 were measured with `max_tokens: 1`.